**`cma-server-admin` for environment keys that you created**

`cma-server-admin` is the admin CLI at the top of the self-hosted Claude Managed Agents release archive. It replaces environment keys that you created yourself for your own workers, since the Helm charts renew only their own key. Replacement has three stages in a fixed order. First, create a new key for the same environment with `mint-key`. Next, move the workers to the new key. Finally, revoke the old key with `revoke-key` once no worker uses it.